**Changing a published page without changing its link**

Suppose Claude Code has already published a dashboard to claude.ai and the page needs one more chart. Describe the change in a prompt, for example "Add a per-region breakdown below the summary chart and republish", and the new version goes to the address the page already had. A task that runs for a long time can also push new versions there as it makes progress. Pages that behave this way are Claude Code artifacts, which Pro, Max, Ultra, Team, and Enterprise plans include.